Deleting a Claude chat, or taking a spend tag off it, doesn't erase a tag value that the user typed by hand. That text remains, and the organization's admins are able to see it, which is why sensitive details don't belong in it. Hand-typed values are possible in Claude Enterprise on web and desktop whenever the tag being applied to the chat is set to "Any value" rather than limited to a predefined list.